Peter Nolan, Head of Asset and Wealth Management at Anthropic, commented on T. Rowe Price's deployment of Claude in the announcement of September 10, 2026. He contrasted the investment firm's starting point with the one he sees as typical, saying: "Most enterprise AI deployments start with the back office. T. Rowe Price started with the people who pick the securities."